The Anthropic account team is the contact for requesting access to self-hosted Claude Managed Agents, the form of Managed Agents that runs on your own server. Access may already be in place, since it can belong to a Claude Console organization. If you are a member of such an organization, sign in to the Claude Console at `https://platform.claude.com` and switch to that organization.